**Case study: one maintenance report, traced through the sandbox's libraries**

A facilities team wants a monthly document on pump inspections, produced by Claude with the Claude API's code execution tool. That tool runs code in a sandboxed container on Python 3.11, and because no packages can be added at runtime, each stage of the job has to map onto something pre-installed.

**Photographs.** Inspectors upload pictures of each pump. Four image formats are supported for upload: PNG, JPEG, WebP and GIF. Inside the container, pillow is available for resizing them to fit a page.

**Timestamps.** The inspection readings come from plants in several time zones. The utility group covers this with python-dateutil and pytz, and it also contains sqlite3 for holding the readings in a table and tqdm for progress display.

**Analysis.** Trends in vibration readings call on the data science set: pandas and numpy for the tables, with scipy, statsmodels and scikit-learn for fitting. Should a pressure formula need rearranging or evaluating to high precision, the math group offers sympy and mpmath.

**Charts.** Both visualization libraries, seaborn and matplotlib, are present.

**Output.** The written report can be built with python-docx, a briefing deck with python-pptx, and an appendix workbook with xlsxwriter or openpyxl. For PDF handling the container has pdfplumber and pypdf.

| Group | Libraries |
| --- | --- |
| File processing | pillow, python-docx, python-pptx, openpyxl, xlsxwriter, pypdf, pdfplumber |
| Utilities | python-dateutil, pytz, sqlite3, tqdm |
| Math | sympy, mpmath |
| Data science | pandas, numpy, scipy, scikit-learn, statsmodels |
| Visualization | matplotlib, seaborn |

Every stage of this report found a match in the table, so the team approved the design without changes.